Rosa runs a small landscaping design studio and wants one shared Claude subscription for herself and her three designers. She has always used a @gmail.com address, and two of the designers use @yahoo.com and @hotmail.com addresses. She wonders whether the whole group can get in.

The Claude Team plan fits a group like hers, with one rule about who opens the account. The account creator must use a business email address. Public domains such as @gmail.com, @yahoo.com and @hotmail.com aren't allowed for the creator, so Rosa has to sign up with an address on her studio's own domain.

Her designers are a different case. Those public domains can be added as permitted domains for other members of the organization. Once Rosa has created the Team account with her business address, she can add yahoo.com and hotmail.com as permitted domains so that those designers can be invited.